**Choosing a subagent's model in the Claude Agent SDK**

If a subagent should run on the same model as the agent that spawned it, use the value `'inherit'`. If it should run on a particular model, give a full model ID or an alias like `'haiku'`, `'sonnet'`, `'opus'` or `'fable'`. Either way, the value belongs in the `model` field of the subagent's `AgentDefinition`. When that field is absent, Claude Code follows the subagent model order to pick one.

```typescript
"test-runner": {
  description: "Runs and analyzes test suites.",
  prompt: "You are a test execution specialist.",
  model: "inherit"
}
```